AI Fluency, as defined in the Claude Academy course "AI Fluency for small businesses", is the ability to use AI in ways that are efficient, effective, ethical and safe. The definition names four qualities together, so efficiency and effectiveness stand alongside ethics and safety. The course presents this definition as a key takeaway of its first lesson, which is addressed to small business owners.